"Qualified" is one of four sorting buckets in the speed-to-lead skill of Anthropic's Small Business plugin, next to Hot, Unclear and Out of scope. It covers an inquiry that fits the business owner's profile and carries no time pressure. The action attached to it is to reply and book. The skill calls Qualified "The default for most good inquiries."